**Q: Editing a skill for Anthropic's small-business plugin, and I want to replace "the default ledger." Am I right that "the connected ledger" is approved wording? Are there others?**

Yes, it is approved. The plugin's connector neutrality rule (`shared/connector-neutrality.md`) treats connectors in one category as peers and prescribes four phrases in place of ranking words like "default" or "preferred":

- "whichever is connected"
- "the connected ledger"
- "a ledger (MYOB, NetSuite, QuickBooks, Xero, or Zoho Books)"
- "the one the owner named as source of record"

The third phrase lists the ledgers alphabetically, the order every list in the plugin uses when naming more than one. The fourth refers to the connector the owner picks for a figure that must come from a single place, such as a cash balance, when two are connected in one category.